Volunteers from several countries send translation fixes to a community-run hiking trail guide on GitHub, and its lead developer wants an agent to tidy the trail data. She plans to mount the repository on a Claude Managed Agents (beta) session and assumes it supplies only data files.

It supplies instructions too. Skills are folders of agent instructions, each with a `SKILL.md` file, and the platform loads those in a mounted repository's root `.claude/skills` directory when a cloud sandbox session starts. No review step comes in between. The repository therefore sits inside the agent's trust boundary, meaning its contents can direct what the agent does.

She should mount only repositories she trusts. Because this one takes contributions from outsiders, she needs to read through `.claude/skills` before she adds it to a session as a `github_repository` resource.